Spend limits by user, found under Organization settings → Usage in Claude Enterprise, lists the individual limits that admins should review before Standard and Premium seats migrate to usage-based Claude Enterprise seats. Any limit that won't cover a user's full usage should be raised. Group spend limits deserve review at the same time, since they also stay in place and apply to all usage. If a spend limit has been set for the usage-based seat type, admins should check that one too.